**How a Code session user sees missing policy limits in Claude Desktop**

Only the Code tab tells a user in the session that part of the organization's policy isn't in force on the computer; a Claude tab session stays quiet. The notice lists which limits Claude Code's managed settings lack, such as `sandbox.enabled: true`, but it omits certain values. Folders, commands, and addresses, for instance, must be found in the organization's own configuration. In Claude Desktop 5.1231.0 or later, the notice can be recognized by its first words: `Your organization's policy isn't fully applied on this computer`.